Conference organisers built five parallel workers to go through the same packet of talk submissions: one judges novelty, one flags overlapping topics, and the rest handle scheduling, level and track. Each worker writes its own role description above the packet. Usage data from the Claude API shows five cache writes and no reads.

Two properties of prompt caching produce this result. Caching is a prefix match on exact bytes, so a different opening line gives each worker a different prefix and a separate entry. An entry also becomes readable only after its first response begins streaming, so workers running at the same time cannot use what the others are still writing. In general, N parallel workers with slightly different prompts over one context write N entries and read none of each other's. When input cost dominates, use fewer lanes over a byte-identical prefix, or one sequential worker.